Anyone looking for the page headed **Security Center** in claude.ai will find it behind a settings item with another label. To reach it, open **Organization settings** and choose **Security posture**. The direct address is https://claude.ai/admin-settings/security-center, which matches the heading. A member who sees "Security Center" at the top after clicking that item has arrived at the Security posture page.